# Architecture Decision Record: Explicit Prefix Mismatch Handling in the C# Ticket Summarizer

**Context.** The summarizer calls the Claude API from C# and returns thinking blocks to the model on every turn. Models with preserved thinking run a prefix check on such requests: each block is tested against the `system`, `tools`, and earlier messages that preceded it when Claude produced it. Our deployments use several of these models, and their defaults differ when `prefix_mismatch_behavior` is unset:

- Claude Fable 5.2, Claude Mythos 5.2, Claude Mythos 5.1, Claude Opus 5.6, and Claude Sonnet 5.6 reject a failing request with a 400 error.
- Claude Fable 5.1, Claude Opus 5.5, Claude Sonnet 5.5, and Claude Haiku 5.5 are "Possible 400 error" models, so the API either rejects the request or returns no error.
- Message Batches API items with the setting unset get no error, and the API can drop the failing blocks.

**Options.** Two routes give one result on every request. The first is an append-only integration: return assistant turns exactly as received (empty thinking blocks included), build `system` and `tools` once per conversation, and add each update as a new final message. Code with those three habits doesn't cause failures. The second is to set `prefix_mismatch_behavior`.

**Decision.** Our prompt builder still rewrites `system`, so we take the second route now. Every request sends the beta header `thinking-binding-controls-2026-08-01` and sets `thinking.block_binding.prefix_mismatch_behavior` to `"error"`. Each failure then becomes a 400 error that we catch, whichever model served the call. The C# SDK spells the setting `PrefixMismatchBehavior`, as Go does; Java and PHP use `prefixMismatchBehavior`.

**Consequences.** The setting applies only to the request that carries it. Calls with thinking off (`"disabled"` or `"between_tools"`) must omit it, since sending it there is a 400 error on every model. The append-only rewrite is scheduled next.